**Our Claude refund agent always begins by calling the order lookup tool. It feels silly to wait for the model to ask. Can I skip that?**

You can, with a technique called prefetching. When your code already knows which tool call the model will make first, have the code make that call itself, outside the agent loop, and place the result in the first user turn. The model then starts with the data in hand, which saves one round trip between the Claude API and your code. Prefetching is recommended for whatever lookup a task always does first, and pulling the order that a refund request refers to is exactly that case. The cost is additional input tokens in exchange for fewer calls.